An empty folder and your Google Cloud project's ID are what you need to fetch the setup file for an API-registered bucket in Enterprise Frontier Safeguards (beta) customer-owned storage. Work in the Claude Console under the same Anthropic organization that made the Admin API registration. Open Data retention, select **Organization**, and find the bucket; **Finish setup** sits next to it. After you pick **Terraform** and give the project ID, save the download to that folder, which is also where the setup commands are run. The file is named `customer-bucket-setup-gcs.tf`.